Each Claude security control gets its own how-to article in a car dealership group's help center, and the developer needs a permanent URL for every article. The first idea is to slugify the title, turning "Single sign-on (SSO)" into a path.

That title comes from `display_name` in the Security posture response of Claude Platform's Compliance API (`GET /v1/compliance/organizations/{organization_id}/security_posture`). It is English display text and its wording can change, which would leave links pointing at the old slug.

The field to build on is `id`, the control's identifier. It never changes and is the same for every organization, so one set of articles serves all of the group's organizations. Examples include `sso_enabled`, `directory_sync_enabled`, `allowed_invite_domains` and `oauth_conditional_access`. The help center can use `id` in the path and show the latest `display_name` as the visible heading.